**Stricter checks and sensitive attributes as breaks**

A value that passed under the old provider and is now rejected leaves its configuration invalid. That can happen when an enum loses a value, when matching becomes case-sensitive, when a length, range, pattern or cross-attribute rule appears, or when `ValidateConfig` or `ModifyPlan` starts refusing it. Outputs can also fail once an attribute they expose is marked sensitive, a mild case that a reviewer should mention all the same. Both kinds sit under "the configuration is no longer valid" in REVIEW.md, the review instructions of the Anthropic Terraform provider.